"Can I just say what I want changed?" asks a private piano teacher. Term is starting, and he needs a new kind of trial lesson, different open hours, a link for parents and a slot for one family that already phoned.

The Calendly listing in the Claude marketplace names all four jobs. According to that listing, Calendly in Claude lets users create and update Event Types, share scheduling links, adjust availability and book meetings "through simple conversations." Event Types is Calendly's term, and his trial lesson is what he would set up as one. After adding Calendly to Claude, he can write his requests in ordinary sentences: create an Event Type for the trial lesson, change his availability, give him a scheduling link to share, and book the meeting for the family that called.